Aiko, a game designer who scripts her own tools, types `/radio` in Claude Code and gets a message in place of the feature. A colleague had switched off a few extras on the shared workstation, and she needs to find the right entry to bring it back.

Claude Code 2.1.333 changed that message. When a command's built-in plugin is off or not running, the message names the plugin exactly as `/plugin` lists it. Aiko can open `/plugin` and look for the same name she just read. The release also changed command answers so that they name only the plugin that wrote them. When a plugin's name appears on a command's answer, it identifies the plugin that produced that answer and no other.